Many teams, according to Anthropic, wait to invite staff to Claude until someone has put in writing how Claude handles their data and what staff are allowed to use it for. Both of those written pieces are covered in a single session for nonprofit admins, the on-demand webinar titled "Claude for Nonprofits: An Admin's Guide to Data Handling and AI Policy".